**How can I get a structured answer instead of free text?**

*My script needs to feed the agent's result into another program. So far I've just been asking nicely for JSON in the prompt. Is there a proper setting in the Python Agent SDK?*

There is. The `output_format` field of `ClaudeAgentOptions` sets the format for structured responses. It takes a dict and defaults to `None`. To describe the shape with a JSON schema, pass `{"type": "json_schema", "schema": {...}}` with your schema under the `"schema"` key.

```python
from claude_agent_sdk import ClaudeAgentOptions

options = ClaudeAgentOptions(
    output_format={
        "type": "json_schema",
        "schema": {
            "type": "object",
            "properties": {"summary": {"type": "string"}},
        },
    },
)
```